The minimum cacheable prompt length is the shortest prompt that Claude prompt caching stores, and each model has its own. The value is 512 tokens on Claude Fable 5.2, Fable 5.1 and Fable 5; Claude Mythos 5.2, Mythos 5.1 and Mythos 5; Claude Opus 5.6, Opus 5.5 and Opus 5; Claude Sonnet 5.6 and Sonnet 5.5; and Claude Haiku 5.5. This holds on the Claude API, Claude Platform on AWS, Claude Models on Google Cloud (Google managed) and Claude in Microsoft Foundry.